An infrastructure engineer at a media company puts Claude apps gateway behind an internal load balancer and expects it to work out its own address from the headers the load balancer adds. He leaves the hostname out of `gateway.yaml` while binding to `0.0.0.0`.

The gateway, which signs Claude Code users in through an identity provider, doesn't infer its address that way. It builds the identity provider `redirect_uri` and its discovery document only from `listen.public_url`, never from `X-Forwarded-*` headers. The field holds the external `https://` origin and is required for any non-loopback bind, which includes his:

```yaml
listen:
  host: 0.0.0.0
  port: 8080
  public_url: https://claude-gateway.internal.example.com
```

He sets it to the TLS hostname that developers reach through the load balancer. With Google Workspace as the identity provider, the OAuth client's redirect URI is `https://<gateway-host>/oauth/callback` on that same host.